Settings > Privacy in Claude Mobile (iOS and Android) holds the controls for sharing voice recordings with Anthropic on Free, Pro, Max, and Ultra plans. There, a user can turn off "Allow us to use your voice data" to stop sharing new recordings, or switch between "Ask each time," which decides per conversation, and "Always allow," which shares eligible conversations automatically. In voice mode, the settings button in the bottom left corner leads to the same place.